Tomás leads a two-person team building a question-answering tool over a museum's collection notes. He needs to split the work into milestones and cannot decide whether to write tests early or add the clever parts first.

The Claude Cookbook guide on Retrieval Augmented Generation (RAG), published by Anthropic on July 2, 2024, gives him an order to copy. RAG lets Claude answer from an organization's own documents, and after setup the guide proceeds like this:

1. Level 1 - Basic RAG
2. Building an Evaluation System
3. Level 2 - Summary Indexing
4. Level 3 - Summary Indexing and Re-Ranking

There are three levels in all, and the evaluation system arrives right after the first one, ahead of both advanced techniques. Level 3 keeps the summary indexing from Level 2 and adds re-ranking with Claude to it.